**Which models the Anthropic Java SDK added on 2026-11-09**

Two models joined the Anthropic Java SDK on 2026-11-09, the release date of version 3.7.0. A developer checking whether an installed copy of the Java SDK includes them can compare its version number against 3.7.0. The identifiers of the two models added in that release were `claude-mythos-5-2` and `claude-fable-5-2`.